**Listing only the sessions of chosen projects**

To retrieve the remote sessions of specific projects in a Claude Enterprise organization, first call List projects in the Claude Compliance API and pick entries where `is_coordinated` is `true`. Those belong to the new projects experience, and no other project IDs are accepted. Then send between 1 and 10 of the `chan_` IDs to the remote session list as `project_ids[]`:

```bash
curl --fail-with-body -sS -G \
  "https://api.anthropic.com/v1/compliance/apps/sessions/remote" \
  -H "x-api-key: $ANTHROPIC_COMPLIANCE_ACCESS_KEY" \
  -H "anthropic-version: 2026-10-21" \
  --data-urlencode "organization_ids[]=91012d09-e48b-438e-a489-1bebfd8fa6f9" \
  --data-urlencode "project_ids[]=chan_01Hq7ZkXw3Tn5vB8mRc2LdPy"
```